**I've set up plenty of Claude Code plugins, so let me check an assumption. With SonarQube Agent Plugins, the plugin itself registers the MCP server and adds the secrets-scanning hooks, right?**

Not quite. According to the plugin's listing in the Claude marketplace, that work is done by the SonarQube CLI, SonarQube's command-line interface. The listing's wording is: "MCP server registration and secrets-scanning hooks are installed by the SonarQube CLI as part of setup."

What SonarQube Agent Plugins supplies is a guided skill for setting up that CLI, along with namespaced slash commands and a startup check for CLI wiring. The MCP server registration and the hooks that scan for secrets arrive through the CLI during the setup step.